**Decision guide: may a commercial-legal skill read another matter's files?**

The commercial-legal plugin in anthropics/claude-for-legal can keep each client matter in its own folder under `matters/`. Its matter-workspace skill sets out when a skill working in one matter may look into another. Take the questions in order.

**Is the flag `off`?** The practice-level CLAUDE.md, the plugin's practice profile, has a `Cross-matter context:` flag, and `off` is its default. In that state the instruction is absolute: a skill working in matter A is never to read files in `matters/B/` for any other matter B. The matter-workspace skill calls this "the confidentiality guarantee the setting exists to provide."

**Is the flag `on`, with no request from the user?** Only the active matter is loaded. Turning the flag on does not change that default.

**Is the flag `on`, and has the user explicitly asked?** A skill may then read across matter folders. The example request is "compare our position on liability caps across the last five vendor matters".

**Is a matter marked heightened or clean-team?** These are the two confidentiality levels other than standard. For such a matter, the "Notes on confidentiality" section of its `matter.md` describes why the level applies, who may see the matter files, and whether cross-matter context is permissible even if it is globally on. That note is where a limit specific to the matter is recorded.

**Who decides whether cross-matter reading is appropriate?** Not the matter-workspace skill, which reads the flag and obeys it. The skill is equally limited on outputs: it doesn't auto-route them. It identifies the active folder for the substantive skill doing the work, and where to write and what to write remain that skill's decisions.